A support prompt for Claude combines fixed reference material, such as business hours and coverage lists, with sample conversations and rules. In Anthropic's Python customer support example for the Claude API (the Acme Insurance chatbot), the reference material is marked by XML tags written directly into each prompt string. One pair surrounds every block of company or product facts, and the tag name is `static_context`.

```python
STATIC_ELECTRIC_CAR_INSURANCE = """
<static_context>
Electric Car Insurance:
Our specialized electric car insurance goes beyond traditional auto coverage,
...
</static_context>
"""
```